**"Now using credits." in Claude**

"Now using credits." is the notification that Claude shows on Pro, Max, and Ultra plans once a request has gone through on usage credits. It replaces the earlier notification that you're approaching your session limit or a weekly limit. Usage credits are the pay-as-you-go funds, billed at standard API rates, that cover work after an included limit is fully used. The switch requires usage credits to be enabled and funds to be available.